# Troubleshooting Claude Code: Fixes from 2.1.154 and 2.1.157

Each symptom below matches a change in one of two Claude Code releases.

**Text renders as garbage in an editor's terminal.** Run `/terminal-setup`. Starting in 2.1.157, it disables GPU acceleration in the integrated terminals of VS Code, Cursor and Windsurf to prevent garbled-text rendering.

**Images will not paste under WSL (Windows Subsystem for Linux).** Version 2.1.157 fixed image paste through the `alt+v` keybinding and fixed screenshot paste on Windows 11. Dragging images in from Windows Explorer became supported in that release as well.

**Typing "workflow" starts a dynamic workflow you did not want.** A dynamic workflow is a run that Claude orchestrates across many background agents, and in 2.1.157 the word "workflow" was its trigger keyword. That version offered a quick way out: backspace, pressed right after the keyword, dismissed the request just as alt+w did, instead of deleting a character. To stop the word from triggering a run at all, 2.1.157 added the "Workflow keyword trigger" setting in `/config`.

**Git cannot clean up a worktree that Claude managed.** From 2.1.157, Claude-managed worktrees are left unlocked once the agent finishes, so `git worktree remove` and `git worktree prune` can deal with them. The release also let `EnterWorktree` switch between Claude-managed worktrees in the middle of a session.

**Several browsers are connected to Claude in Chrome.** Version 2.1.154 added a choice of browser. Open `/chrome` and pick "Select browser…", or choose in-chat when a browser action runs while multiple browsers are connected.